Suppose you like Claude Code's dark preset but want new colors for the prompt accent, error text, and success text. A custom theme does this by keeping `base` at `dark` and listing `claude`, `error`, and `success` under `overrides`, here with the values `#bd93f9`, `#ff5555`, and `#50fa7b`. Save the following JSON as `~/.claude/themes/dracula.json`:

```json
{"name": "Dracula", "base": "dark", "overrides": {"claude": "#bd93f9", "error": "#ff5555", "success": "#50fa7b"}}
```